**Installing the packages for an OAuth-protected Python MCP server**

`mcp`, `httpx2`, and `pyjwt[crypto]` are the three packages behind a Python Model Context Protocol (MCP) server that accepts OAuth access tokens in JWT form. The `mcp` package is the MCP Python SDK. HTTPX2 fetches the authorization server's metadata, and PyJWT verifies each token. PyJWT's `crypto` extra is part of the install because the tokens are signed with RS256, which needs it.

```bash
pip install "mcp>=2.2" "httpx2>=2.5" "pyjwt[crypto]>=2.14"
```